**Q: We've got several gateways registered in Claude Tag already. Authorization servers are a separate category, so they don't touch that limit, do they?**

A: They do. An organization can register up to 5 gateways for Claude Tag federated agent access, and an authorization server's audience address counts as one of those 5. The audience address is the value in the server's **Issuer URL** field, or its token endpoint when that field is empty. For example, an organization with four gateways registered reaches the limit of 5 once it adds an authorization server's audience address. Count the gateways you already have (the services of yours that verify Claude's identity token on every request) before connecting an authorization server.